**The `1/sqrt(n·reps)` formula for eval noise**

`1/sqrt(n·reps)` approximates the noise floor of a pass-rate in an eval for a Claude-powered application, that is, roughly how far the rate can move by chance. In the formula, `n` is the number of cases and `reps` is the number of repetitions per case.

```
noise floor ~ 1/sqrt(n·reps)
25 cases × 2 reps -> 1/sqrt(50) -> about ±14 points
```

The estimate is approximate and applies to a pass-rate. Raising either `n` or `reps` lowers it.